**Our identity team owns app registrations, so I have to file a request. What spec do I hand them for the self-hosted Claude Managed Agents terminal login?**

Ask for a native ("public") application with these properties:

- It has no client secret.
- It uses the authorization code grant with PKCE.
- Its redirect URI is `http://127.0.0.1/callback`.

This is the application behind `cma-server-admin login`, the command that developers run to sign in from a terminal. Check the redirect URI against your provider before filing, because some need a different one. Microsoft Entra ID takes `http://localhost/callback`, and a provider that insists on a port takes a fixed-port URI such as `http://127.0.0.1:8123/callback`. With either alternative, developers add a matching `-listen` flag to the login command. Once the application exists, it goes into the issuer entry as `login_client_id`.